**Q: What's the least-code way to run async tools with Claude? I was hoping for either the SDK helper that loops over tool calls or one big batch job.**

Neither option works. The tool runner in the SDKs is not available with async tools, so you write the async tool loop yourself and call the Messages API directly.

Batch processing is not available either. Inside a batch, a request that contains the wait tool (the tool Claude calls to wait on a running call) or `status` ends with an `errored` result. If you share request-building code between batch jobs and direct Messages API calls, make sure that neither the wait tool nor `status` reaches the batch path.